**Q: Minimal tmux config for Shift+Enter newlines in Claude Code? Don't care about notifications.**

Two lines in `~/.tmux.conf` cover it:

```bash
set -s extended-keys on
set -as terminal-features 'xterm*:extkeys'
```

Run `tmux source-file ~/.tmux.conf` to apply them to the running server. Sourcing the file is not the last step: detach from tmux, attach again, and then restart Claude Code. Without these lines, Shift+Enter inside tmux submits the prompt. The outer terminal has to support Shift+Enter for newlines too, which gnome-terminal, for example, does not. Ctrl+J, or `\` followed by Enter, adds a line break in every terminal with no setup.